**Testing how an MCP Server Card is hosted without importing it**

To examine the hosting of a Server Card, the static JSON document describing a remote MCP server, without adding the server or connecting to it, use the import dialog in the MCP Inspector web client 2.21.0 or later. Supply a card URL, a catalog URL or a domain. The MCP server's own URL is the wrong input here, because this action skips the `<url>/server-card` fallback and tests the address as typed. Click the arrow on the **Fetch** split button to switch it to **Check**.